**Q: I assumed any MCP server over HTTP needs session IDs and session tracking. Do I have to build that before Claude can call a simple tool?**

No. The server in Claude's MCP server quickstart is stateless, meaning it keeps no session between requests. It uses the Streamable HTTP transport, where each POST to `/mcp` is one MCP request. In the MCP TypeScript SDK, shown here in JavaScript, you turn sessions off by passing `undefined` as `sessionIdGenerator`:

```js
import { StreamableHTTPServerTransport } from '@modelcontextprotocol/sdk/server/streamableHttp.js';

const transport = new StreamableHTTPServerTransport({ sessionIdGenerator: undefined });
```

Keeping no session is the simplest shape, and it is enough for tools like the quickstart's `roll_dice`, which takes `sides` and `count` and returns the rolls with their total.